A consultant for a city library system is automating the days when its help line is shut, and she wants a report of everything attached to those days. One permission name in her notes looks like a typo.

It matches the listing. The Zoom plugin for Claude, in the `anthropics/knowledge-work-plugins` repository, has a granular scopes reference mapping Zoom Contact Center endpoints to OAuth scopes, the permission strings an app requests. Closure sets are created, read, updated and deleted with the `closure_hour` resource, as in `contact_center:write:closure_hour:admin`. The list endpoints are:

| Endpoint | Scope |
|---|---|
| List closures | `contact_center:read:list_closure_hours:admin` |
| List the closures' queues | `contact_center:read:closure_hour_queue:admin` |
| List the closures' flows | `contact_center:read:clousre_hour_flow:admin` |

The flows scope is spelled `clousre`, with the letters swapped, in that reference, while the other entries read `closure`.